A junior attorney at a software company opens the file for a skill her team uses, hoping to copy the legal test for contractors in her state straight into a memo. She finds no statute or threshold to copy.

That absence is deliberate. The worker-classification skill, in the employment-legal plugin of Anthropic's claude-for-legal GitHub repository, says of itself: "This skill teaches the reasoning pattern. It does not state the law." It requires that every test formulation, statutory citation, threshold and carve-out come from current research for the applicable jurisdiction.

For her memo, this means the skill supplies a way of walking a proposed engagement through the tests, while the legal content has to be researched for her state. The plugin tags citations by source, so she can tell which came from a research tool and which need checking before a lawyer verifies and decides.